A comic-lettering app keeps dialogue in text files on the developer's own machine. She asks Claude to fix a typo, sees it request a file, and is puzzled that nothing on disk changes by itself.

The text editor tool on Claude Platform is a client-side tool run in the developer's environment. Claude issues commands such as `view` or `str_replace`, and her application performs them and replies with a `tool_result`. If the file is missing, for example, the application returns an error message with `"is_error": true`.

That client-side design is also the detail recorded with the tool's data handling status. The text editor tool is eligible for zero data retention (ZDR), with the caveat that restrictions apply to Covered Models. The endpoint to which this applies is `/v1/messages`, the Messages API, used with the `text_editor` tool.